**Q: Different groups in our org get different server-managed Claude Code settings. Whose allowlist counts for an org-wide marketplace?**

The catch-all one. When you give groups different server-managed settings, claude.ai checks a plugin marketplace added for the whole organization against the allowlist in the configuration named **Everyone else**.

The allowlist is the `strictKnownMarketplaces` setting, a list of marketplace sources that plugins may come from. When it's set in the claude.ai admin console, claude.ai refuses a git repository that it doesn't allow. So if claude.ai refuses a repository you're adding for the whole organization, look at the allowlist under **Everyone else** rather than the one in a particular group's configuration.